Each month, Ingrid re-explains the same two things before a cloud cost review can begin: how large an increase has to be before her operations team cares, and that the planned load test is expected and should not be reported again. She keeps these notes in a text file and pastes them in every time.

In Claude Cowork, a project removes the repetition. The cloud cost anomaly workflow uses a working folder that holds the billing CSV, the tag-to-team mapping, and last month's report, with Claude given access through the Claude desktop app. Creating a project from that folder makes the thresholds and known-okay exceptions persist from month to month.

For Ingrid, the threshold is the cutoff for flagging a line, such as more than 20% over trend, and the load test is a known-okay exception. Both carry into the next review.